To read only the Compliance API activities that appeared since your previous run, keep a cursor between runs. Drain the Activity Feed (`GET /v1/compliance/activities`) until a response reports `has_more` as `false`, then store that last response's `first_id`. The next run supplies the stored string, without modification, in the `before_id` parameter. A backfill travels in the opposite direction and uses the other pair of names: `last_id` is the value you save, and `after_id` is the parameter that carries it.